**`from: creator_issuer` headers and related rules**

Headers that you fill with `from: creator_issuer` are one of four places where rules outside a self-hosted Claude Managed Agents server can match the issuer's URL. The others are your own authorization service's rules and grants, the `actor_iss` claim of agent tokens, and `principal.issuer` in callback requests for short-lived tokens. When an upgrade from 0.17.0 or earlier moves the issuer off `http://`, add the HTTPS URL to each such rule. An overlooked deny rule silently stops applying.